Getting a paper and its data in front of Claude takes one of two actions in Claude.ai. A user can drag the manuscript and the data files onto the chat box area and drop them there. Someone who prefers to look through their files first can click the (+) button in the chat bar and pick them. Either route supplies the context Claude needs to check the paper's statistics.